**Q: What do the parts of this header mean? `traceparent: 00-1d5dcf464f37ba0cf3357bef68d5319e-a33e2f3d458804bc-03`**

That is the trace-context header the anthropic SDK attaches to a request when OpenTelemetry propagation is on. Its format is `00-<trace id>-<span id>-<flags>`. In your example:

- `1d5dcf464f37ba0cf3357bef68d5319e` is the trace ID, shared by all spans in the trace.
- `a33e2f3d458804bc` is the span ID of the SDK's CLIENT span for the request.
- `03` holds the flags. Bit 0 is the sampled flag and bit 1 marks the trace ID as random, so `03` means both are set.

The Claude API reads the two IDs and parents its own SERVER span under the SDK's span, which puts both in one trace. Server-side spans exist on the Claude API only, and both halves are in beta.